**Turn off risk detection**, found under **More actions** in the console, stops the checks that review agent sessions for risks in self-hosted Claude Managed Agents. Turning the feature off on the server as well is a further step. First resume any paused agents that should run again, since the console can't resume them afterward. Then set `serve: false` under `risk_detection` in the server's settings file and apply the change.